During a test run, Dmitri's whole outbound gateway stopped after his approval script asked twice for the same upload's contents. He had expected one failed request, not a shutdown. This is how srt-proxy, the standalone proxy in Anthropic's Sandbox Runtime, treats its link to the decider, the process that approves requests. A protocol violation in either direction kills the link. Violations include a malformed frame (a length-prefixed JSON message), a verdict for an id that nothing is waiting on, and a second `need_body`, the verdict that asks for the request body:

```json
{"t":"verdict","id":7,"action":"need_body","max":1048576}
```

Every pending and later request then gets 503, and the proxy shuts down. A decider that dies, meaning its stream ends, is handled the same way: pending requests get 503 and the proxy exits. It never forwards a request with no decider.